**Q: I'm setting up an internal question-answering agent in Claude Cowork. How do I get it to know where to start looking across our wiki and repos?**

Give it a working folder. Drag the files that anchor the agent into one folder: your service catalog export, the team directory, the glossary, and the "where to find things" onboarding doc. Then give Claude access to that folder in the Claude desktop app.

These files become the agent's routing table, the reference it consults before searching anywhere else. The service catalog and team directory tell Claude where to look and who to point people to. An "Ask the Company" folder might look like this:

```
Platform / ask-company
  service-catalog.yaml
  glossary.md
  team-directory.md
```